**Keep-tail compaction on the Claude API**

Compaction replaces part of a long conversation with a summary so that later requests use less context. In on-demand compaction, the application asks for the summary itself by adding `"compaction": {"type": "summarize"}` to a Messages API request, and the API returns a compaction block that stands in for the summarized messages. Keep-tail compaction is a beta variant, used with the header `compact-2026-09-04`, in which only the older turns are summarized and the most recent turns follow the summary word for word. It suits conversations where Claude must read the last few exchanges in their original text.

The technique rests on one behavior of the API: every message sent in a compaction request is summarized. A turn stays verbatim only if it is left out of that request, so the application sends the older turns alone and holds the recent ones back.

Compared with the ordinary compaction loop, two things differ. The first is the input to the compaction request, which is the older messages instead of the whole history. The second is what follows the block. The next request is assembled in this order:

1. the returned compaction block
2. the kept turns
3. the new `user` message

The `stop_reason` check, the rules for continuing from a summary, and all requests after the swap work as they do in the ordinary loop.

On the Claude API, the supported models are Claude Fable 5.2, 5.1 and 5; Claude Mythos 5.2, 5.1, 5 and Claude Mythos Preview; Claude Opus 5.6, 5.5, 5, 4.8, 4.7 and 4.6; Claude Sonnet 5.6, 5.5, 5 and 4.6; and Claude Haiku 5.5.